Picture a Node.js service, written in TypeScript, whose company gets its Claude access from Microsoft Foundry. The developer setting it up needs the platform package that Anthropic publishes for Foundry, so the first step is this command:

```bash
npm install @anthropic-ai/foundry-sdk
```

With the dependency in place, the service works through the class that the package supplies, `AnthropicFoundry`. Each cloud platform supported by the Anthropic TypeScript SDK has its own named client, and this is the one for Foundry.